**What the entity-compliance skill leaves to people**

The entity-compliance skill in the corporate-legal plugin of Anthropic's claude-for-legal repository does not file anything. What it produces is a tracker and a to-do list, and the filing itself is done by the attorney, outside counsel or the registered agent. Nor does the skill pull good standing certificates. It records when a certificate was last confirmed, while obtaining one is a manual task or goes through the registered agent.